Who the parties are, what happened when, loose working notes and generated work each have their own place in Anthropic's commercial-legal plugin (claude-for-legal repository). Client, counterparty, matter type, key facts and overrides go in `matter.md`. Events, decisions, drafts and reviews are logged by date in `history.md`. Unstructured notes belong in `notes.md`, and skill outputs can go in `outputs/`, which is optional. Together these make up a single matter's `<slug>/` folder.